**My fallback chain ends at Claude Haiku 4.5, reusing the primary model's adaptive config. Will it hold?**

It won't. Claude Haiku 4.5 returns a 400 error when the Messages API `thinking` type is `"adaptive"`, and so does Claude Opus 4.5. The fallback request needs its own `thinking` value.

If you want thinking from either model, use type `"enabled"`. That is extended thinking, where Claude thinks against a token budget, and it requires you to supply `budget_tokens`. The type is deprecated in general, yet it is the only one that yields thinking on these two models.

If the fallback can go without, remove the `thinking` field or send `{"type": "disabled"}`. Either way, thinking is off on Haiku 4.5 and Opus 4.5.